Can an automated invite add to the number of purchased seats on a Claude Enterprise plan with a finite seat pool? It can't: when no seat is free, the Admin API answers with a 400 error instead of purchasing one, and someone has to add seats through plan management before a retry. While seats remain, each invite draws one automatically from the lowest tier with availability. The caller has no way to name a tier in `POST /v1/organizations/invites`.